Changing Claude's instructions for a Slack channel from code takes more permission than looking at them. Reading calls for `read:claude_tag`; making changes calls for that scope plus `write:claude_tag`. A developer therefore tells the organization's primary owner which scopes are needed and asks that person to create the key, then places it in `ANTHROPIC_API_KEY`, where the API's samples look for it. This credential is an Enterprise Admin API key, used here with the Claude Tag API (beta, Claude Enterprise organizations only).